`ANTHROPIC_API_KEY` takes priority over `ANTHROPIC_AUTH_TOKEN` when the Anthropic SDK or the `ant` CLI finds both set. For calls to the Admin API's IP allowlist endpoints (beta), the first variable supplies a key and the second supplies an access token. To have the token sent, remove the key from the environment:

```bash
unset ANTHROPIC_API_KEY
```